**Q: Am I right that the Flint plugin lets me edit and even publish a site without switching out of my terminal?**

Yes. The Flint plugin, from the Claude plugin marketplace, connects to Flint's platform via MCP, and through that connection you can work on websites without leaving your terminal. Its listing names four kinds of work: creating pages, updating content, redesigning sections and publishing sites.

Flint's platform is the home of an AI website builder, so the terminal requests are plain-language descriptions. A content update, for instance, can be phrased the way this example from the listing is:

```
Update the hero section to say 'Welcome to the Future'
```

Publishing is requested the same way, from the same terminal.